An astronomy club's image-stacking helper needs a hosted place to work, with limited network access but with package managers allowed. In Claude Managed Agents (beta), networking settings like these belong to an environment, created with a `name` and a `config`. This Python call uses the `cloud` type and `limited` networking with `allow_package_managers` turned on:

```python
environment = client.beta.environments.create(
    name="stacking-env",
    config={
        "type": "cloud",
        "networking": {"type": "limited", "allow_package_managers": True},
    },
)

session = client.beta.sessions.create(
    agent={"type": "agent", "id": agent.id, "version": agent.version},
    environment_id=environment.id,
)
```

The link between the two resources is the environment's `id`, handed to the session-creation call as `environment_id` next to the agent reference. Here `agent` is the object returned earlier by `client.beta.agents.create(...)`. The club makes this environment once and passes the same `id` for every observing night's session.